Local session transcripts in Anthropic's Compliance API, which record sessions on users' machines, mark some omissions with stand-ins. Where binary content such as an image was left out, the transcript shows a placeholder `text` block. Where the system prompt would be, a marker message appears instead. Citation metadata on `text` blocks is another item that local transcripts do not include.